MCP tool helpers were added to the Anthropic Go SDK (`anthropic-sdk-go`) in version 1.41.0, released on 2026-05-06; MCP is the Model Context Protocol. A second MCP feature, support for MCP Tunnels, followed in version 1.58.0 on 2026-07-16. The 1.77.0 release of 2026-09-30 still described MCP tunnels as beta.